Hana, a backend developer at a logistics firm, is puzzled by two tools on her MCP server. One runs for a quarter of an hour through Claude Code without trouble. The other is cut off much sooner. The first sends a short message on how far along it is after every warehouse it syncs, and the second sends nothing until it finishes.

The difference comes from the idle timeout, Claude Code's built-in time limit for MCP tools. Claude Code starts a timer at the moment Claude calls a tool. Each progress update from the tool puts the timer back to zero. If the timer climbs to the idle timeout while the tool is still working, Claude Code ends the call.

Her first tool keeps resetting the timer, and her second never does. Adding progress updates to the second tool, sent until the work is complete, solves the problem.